Passing a file-like object to `load()` in the TypeScript port of toml 0.10.2 is meant to throw `TypeError`, with a `TODO(port)` marker left in the code, since no parity scenario comparing the two implementations uses such objects. Only a string path or an array of paths is accepted. Decode failures keep their Python shape: an `Error` subclass with `doc`, `pos`, `lineno` and `colno`, constructed at the same sites, declared as `class TomlDecodeError extends Error`. Both decisions come from `examples/run1-toml/RULEBOOK.md` in anthropics/code-migration-kit-with-claude-code.